**"Remember for this channel" in Claude Tag**

Asking Claude Tag (Claude in Slack) to remember for a channel sets how Claude behaves there. Claude adapts to instructions but won't guess that you want it to, so state the behavior. It works for more structure:

```text
@Claude remember for this channel: always format reports as a table, and ask before posting anything longer than a screen.
```

It also works for less noise:

```text
@Claude remember for this channel: keep replies to three sentences unless someone asks for detail.
```

Check what stuck by asking Claude what it remembers about the channel.